Hundreds of documents to review, many sources to cross-check, or one step to repeat over many items: work like this splits across agents, and Claude Managed Agents handles it with dynamic workflows. The agent config turns them on through the `multiagent` field:

```yaml
multiagent:
  type: "multiagent_20261001"
  workflows: {type: "enabled"}
```

The system prompt also needs a line telling the agent which kinds of tasks warrant a workflow run.